**Stopping file snapshots in an interactive Claude Code terminal session**

By default, Claude Code snapshots each file Claude edits. To stop that in an interactive terminal session, add the following to a settings.json file. The cost is that `/rewind`, which depends on those snapshots, has nothing to restore files from.

```json
{
  "fileCheckpointingEnabled": false
}
```

The key is `fileCheckpointingEnabled`, and `false` replaces its default of `true`. It isn't the right control for the desktop app's Code tab or the VS Code chat panel, where the `CLAUDE_CODE_DISABLE_FILE_CHECKPOINTING` variable does this job.